**I'm new to this, and I figured the CARTO integration for Claude was just for drawing maps. Is there really nothing in it for querying data or moving it in and out?**

There is. Alongside its map tools, the CARTO listing in the Claude marketplace includes six query and data tools. Two are for queries: `execute_query` and `execute_async_query`. The other four are `explore_data`, `import_data`, `export_data` and `export_activity_data`. Note that the two export tools are listed separately, so `export_data` and `export_activity_data` are distinct names. According to CARTO, queries made through the CARTO MCP Server run in the customer's connected data warehouse or lakehouse, such as BigQuery, Snowflake or PostgreSQL, and Claude operates with the user's existing permissions.